The sales team's `incoming-leads` channel turned up among the channels matched by a rule that Stelian Demir had written only for incidents. His pattern was `inc*`.

Claude Tag channel rules match Slack channels by name, and in a pattern `*` stands for any run of characters. Nothing in `inc*` marks where the prefix ends, so it catches any name beginning with those three letters. The fix is to include the separator:

| Pattern | `inc-1234` | `incoming-leads` |
| :- | :- | :- |
| `inc-*` | Matches | No match |
| `inc*` | Matches | Matches |

The difference matters because a rule grants its bundle of access to matching channels and can also send their new sessions to a self-hosted environment. Editing patterns needs an Owner of the Claude organization, so Stelian needs that role to use `inc-*`.